**Admin API ownership of plugin and connector data**

The Admin API, not the Compliance API, serves a Claude Enterprise organization's plugins, plugin marketplaces, connectors and members' connector requests. Plugins and marketplaces belong to its Plugins API, while connectors and requests belong to its Connectors API. A Compliance Access Key (`sk-ant-api01-...`, the Compliance API's credential) with `read:compliance_org_data` can call the read endpoints of both directly, as long as the Compliance API is on. The Connectors API is in beta, needs the `anthropic-beta: ce-connectors-2026-09-16` header, and isn't available to organizations with HIPAA readiness enabled.